The round loop of `/math-proof:siege`, a skill in the math-proof plugin for Claude Code, runs for r = 1, 2, up to MAX_ROUNDS (14 by default). A round has four steps. In (a) Plan, one `math-proof-judge` sub-agent is launched with the plan brief. In (b) Check, the bookkeeping script ledger.py issues a verdict on the plan. In (c) Wave, workers answer the queries, which are the self-contained questions written for that round. Step (d) Screen launches no sub-agent at all.